A video-rendering service is planning an agent whose tools run on the company's own machines, next to its encoders. The company uses Claude through Claude Platform on AWS. The developer's plan has two line items: obtain a key for the worker process, and attach a store of memory to each run.

Both items need revising for that platform. The feature in question is a `self_hosted` environment in Claude Managed Agents, where Anthropic runs the agent loop and the developer's own worker executes the tools. On Claude Platform on AWS, that worker authenticates with IAM instead of an environment key, so the plan should cover IAM access for the worker.

The second item has to go. Sessions there, meaning the individual runs of the agent, can't attach memory stores, so the rendering agent must be designed to work without one.